**Design note: displaying limits from denied spend limit increase requests**

Our admin dashboard denies requests through the Claude API's beta organization API and shows the returned `BetaSpendLimitIncreaseRequest`. This note records how the dashboard treats the object's enumerated values and its `spend_summary`, a nullable `BetaSpendSummary` row that reports one member's effective limit.

**Status and period labels.** We map three statuses, `"approved"`, `"denied"` and `"pending"`, and three periods, `"daily"`, `"weekly"` and `"monthly"`. The summary row has its own `period`, which names the period that its effective limit and spend cover. We label the row's money figures with that value.

**Currency.** The dashboard does not hardcode dollars. The row's `currency` is the ISO 4217 code of the organization's billing currency, and both `amount` and `period_to_date_spend` use it as their unit.

**Limit amount.** The API sends `amount` as a string holding a non-negative integer in the currency's minor unit. For USD that unit is cents, so `"50000"` displays as $500.00.

**Missing limit.** A `null` amount displays as "no limit for this period", never as "unlimited". Periods resolve independently of one another. A member with no daily limit may still be capped by a weekly or monthly one, and a single row says nothing about the other periods.

**Automatic raise.** The `auto_raise` field describes the automatic raise on the limit identified by `spend_limit_id`. We hide that panel when the field is `null`. It is `null` whenever `source` is something other than the member's own per-user limit (type `user`), and also when such a limit has no automatic raise. Because two situations produce the same `null`, the dashboard checks the type of `source` before it words any explanation.